**Q: Budget review is tomorrow. If we move from Claude Sonnet 5.5 to Claude Sonnet 5.6, do our token rates change, and what engineering work should I flag?**

The price per token is the same on both models. Flag two big Messages API changes. Thinking can't be disabled on Claude Sonnet 5.6, so a request that turns it off returns a 400 error. Edits to earlier conversation turns also return errors by default: when you send thinking blocks back, keep everything before them unchanged.

A quieter change is the default effort, the parameter that controls how much the model thinks. It drops from `high` on Claude Sonnet 5.5 to `medium` on Claude Sonnet 5.6. To keep the old level, set it yourself:

```python
output_config={"effort": "high"}
```